**Q: Leaky bucket, sliding window, something custom? Which one does the Claude API use for rate limiting?**

Token bucket. The Claude API applies the token bucket algorithm for rate limiting, so that's the term to use in architecture notes and the one to search for when reasoning about throttling. The limits themselves are maximums on requests per minute (RPM) and tokens per minute (TPM), and they come with your organization's usage tier. Anthropic's Rate limits page at `https://platform.claude.com/docs/en/api/rate-limits` has detailed information on the algorithm, along with usage tiers and how to request higher limits. Your organization's own figures are shown in the Claude Console under Rate limits.